Work that affects other teams is where one Nuro engineer stops letting Claude Code act on its own. If Claude Code is reviewing a Pull Request for him, he switches to interactive mode and looks at each review before it is sent. All of his own coding runs in auto mode, where a classifier evaluates actions in place of approval prompts, usually across three or four parallel sessions. The engineer is Kai Zhou, who explained in Anthropic's August 2026 article: "I don't want to sit there and click approve all the time."